**A Claude Code background session can't edit the main checkout**

When Claude Code rejects a background session's edits in your main checkout, waiting for an `EnterWorktree` call that the session has no tool to make, three fixes exist and each is enough alone. Launch the session with `claude --bg --worktree`. Change `worktree.bgIsolation` to `"none"`. Or create a git worktree with `git worktree add` beneath the session's starting directory and have Claude edit there. The situation arises while the settings key `permissions.blockWritesOutsideWorkingDirectories` is on, which removes the worktree tools or refuses calls to them.